Preserving an agent's effort level while switching its model for one session takes an explicit step in Claude Managed Agents (beta). The level configured on the agent is not carried into the session, since the override substitutes the complete `model` object. Without a stated level, the overriding model's default applies. The level must also be one that this model supports, or the create request fails with a 400 error. State it in the `effort` field, nested in the `model` object of `agent_with_overrides`.